**Streaming and `browser_toolset_20260801`**

`browser_toolset_20260801` is the toolset entry that declares the browser use tool in a Claude Messages API request, giving Claude member tools such as `navigate`, `read_page`, and `left_click`. It supports whole-input streaming only. When the request is streamed, the `input` of each member call is delivered in a single `input_json_delta` that holds the complete value. An application that runs the browser calls therefore receives all of a member's arguments at once and has no partial JSON pieces to join for that call.